# Questions developers ask while testing a lazy-auth connector for Claude

A lazy-auth MCP server delays OAuth sign-in until Claude calls a protected tool. These questions come up while testing one.

**Claude Code returned a sign-in message for my orders tool. Is something broken?**

No. Calling a protected tool while signed out, for example with `--allowedTools mcp__authtest__get_my_orders` on a server named `authtest`, gives Claude the tool result `MCP server "authtest" needs you to sign in again (run /mcp to re-authenticate)` in place of order data. Run `/mcp` in an interactive Claude Code session to sign in.

**My server is behind a tunnel. Where do I add it in Claude?**

Go to the Connectors directory at claude.ai/customize/connectors, select **Add**, choose **Add custom connector**, and enter the tunnel's `/mcp` URL.

**Why do requests through the tunnel fail when local ones work?**

Check how the app was built. One that comes from the MCP SDK's `createMcpExpressApp()` needs the `allowedHosts` option before tunneled requests succeed.

**Does staging share cached OAuth metadata with production?**

It does not. Claude's discovery cache, which holds the OAuth metadata Claude fetches for a server, has one entry per server URL. Distinct URLs such as staging and production are cached independently of each other.

**Must each user's cached metadata expire before a change reaches them?**

There is no per-user expiry. Every Claude user connecting to the same server URL shares that URL's one cache entry.